In the Claude API, fine-grained tool streaming (unbuffered delivery of tool input) introduces no new event types. Its fragments travel in the streaming messages events that standard tool use already relies on: `input_json_delta` events, each holding a `partial_json` string. Concatenated in order, those strings form the tool's full input. The server does not validate them, so the joined string might not be valid JSON.